A perpetual growth rate g of 2.5% is the base case when Anthropic's initiating-coverage skill estimates terminal value; the typical range is 2.0-3.0%, and g should stay at or below long-term GDP growth. Final-year unlevered free cash flow is multiplied by (1 + g) and divided by the weighted average cost of capital (WACC) minus g. With illustrative inputs of $500M, 2.5% and 10.8%, this gives $6,175M. Task 3 of the skill, in the anthropics/financial-services equity-research plugin, labels this approach Method 1: Perpetuity Growth and marks it as preferred.